Claude Code Analytics API requests carry no charge. The endpoint, `/v1/organizations/usage_report/claude_code`, belongs to Anthropic's Admin API and returns daily aggregated Claude Code usage metrics for an organization. Fetching one page of 20 records or following `next_page` cursors through many pages costs the same amount: nothing. Free access still requires Admin API credentials, such as a Console Admin API key or an access token with the `org:admin` scope. Keys scoped to a single workspace don't work.